`no identity issued` is what `spire-agent api fetch jwt` returns from an unattested host shell, and it is the most common failure when verifying SPIFFE Workload Identity Federation for the Claude API. The SPIFFE Workload API attests whichever process calls it. For a Kubernetes registration entry, run the command in a pod that satisfies the entry's selectors and mounts the agent socket, for example with `kubectl exec`. On VMs and bare metal, run it as the user or process matching the entry's `unix:` selectors.